No waiting period separates confirming a move away from monthly billing on Claude Team and the beginning of the new plan. Suppose an Owner or Primary Owner makes the change partway through a month that is billed monthly. As soon as the subscription is confirmed, the team is on its new annual Team plan.